**Hooks in Claude Code**

Hooks automate actions in Claude Code. A hook runs your script, HTTP request, MCP tool call, prompt, or subagent when Claude Code reaches a lifecycle event. Such events include tool execution, session boundaries, prompt submission, permission requests, and compaction. Hooks execute outside the main conversation and load nothing into context by default. Their context cost is zero unless a hook returns output that gets added to your conversation as messages.